Claude Desktop's built-in SSH client rarely acts as a fallback on Windows when `sshTransport` is `system-openssh` and `sshClientPath` names an OpenSSH client. It tries the SSH remote session connection in two cases only: the named file exists but Windows won't start it, or the named client gives no answer when Claude Desktop tests it. If the named file is missing from the device, the built-in client doesn't take over and every SSH connection fails.